**We already have TikTok posts that did well, and I'd love to turn them into ads. Am I right that Social Ads by OG supports that?**

You are. The `tiktok-ads` component of the Social Ads by OG plugin for Claude includes Spark ads from existing posts, as its marketplace listing puts it. If you have fresh material instead, video and image uploads are covered as well. The rest of the TikTok list takes in campaigns, ad groups, ads, identities, pixels and events, lead forms, direct message and WhatsApp ads, and Smart+.